`ANTHROPIC_AUTH_TOKEN` is the environment variable from which the Claude SDK and the `ant` CLI take an exported token, provided that `ANTHROPIC_API_KEY` isn't set. With both variables present, the key is the one used and the token is passed over. After the key variable is unset, each call that the SDK or the CLI makes from that shell carries the exported token. The active profile, the CLI's currently selected stored sign-in, has no bearing on this.

```bash
unset ANTHROPIC_API_KEY
export ANTHROPIC_AUTH_TOKEN=$(ant auth print-credentials \
  --profile admin --access-token)
```